One update, not a series of partial ones, takes a Claude Managed Agents (beta) agent off the `coordinator` type. It carries the whole `multiagent` block, including any advisor, with `type` set to `"multiagent_20261001"` (a type that Amazon Bedrock doesn't offer). The agents it delegates to need no rewriting. Their existing entries are copied over:

```json
"subagents": {
  "type": "enabled",
  "predefined_agents": [
    { "type": "agent", "id": "agent_01J8XkN5uT3vHpLqRfWdY2" }
  ]
}
```

The field that holds those callable agents is `subagents.predefined_agents`.